Before setting aside time for a recorded talk, a postdoc in ecology wants to know whether it will answer her three questions about Anthropic's research workbench: what it is for, what it looks like in use, and how a newcomer begins.

Anthropic's on-demand webinar "Claude Science AMA: How to accelerate scientific discovery" lists three topics that match them. The first is why Anthropic built Claude Science, its AI workbench for every stage of scientific research, and what problems it solves for scientists. The second is a set of live demos showing how Claude accelerates scientific discovery. The third is what it takes to get started, covered with tutorials and best practices. The postdoc can therefore expect the rationale, the demonstration and the practical first steps within one session, which also includes an open Q&A with the product team.